Plugins that a person installs in Claude Code can be kept away from what their organization controls: its pinned environment, permission rules, tool policy, managed settings, prompt content and classic hooks. They can also be stopped from running the model's call ahead of the moment it is allowed. Both protections come from a single mod, meaning a plugin built on a hooks module, that ships inside Claude Code. Its name is `sec-default`, and its code is in `mods/sec-default` of the anthropics/claude-code repository.